**Roles for managing Claude Platform user profiles**

The developer role is the lowest role that lets a credential create or manage user profiles on Claude Platform. A user profile is the record that lets Anthropic tell one end customer's API traffic apart from other traffic. When the credential belongs to a person, the accepted roles are developer, admin, owner, and primary owner, held in the organization. When it belongs to a service account, the accepted roles are developer and admin, and the role can be held in the organization or in the workspace.